The cowork-plugin-customizer skill from Anthropic's knowledge-work-plugins repository requires plain, nontechnical language in all user-facing output, meaning todo list items, questions and summaries. Claude is never to mention `~~` prefixes, placeholders or customization points (the markers of template values awaiting replacement) to the user. Everything is to be framed in terms of the plugin's capabilities and the organization's tools. The skill offers "Learn how standup prep works at Company" as a good todo item and "Replace placeholders in skills/standup-prep/SKILL.md" as a bad one.